**Need a delegation policy for a Claude Opus 5 system prompt. Which rules belong in it?**

Four rules make a solid policy, since Claude Opus 5 delegates to subagents (helper agents) more readily than prior models: reserve them for big parallel work, skip them for quick jobs, keep them out of self-checking, and prefer one to many. A ready-made version:

```text
Delegate to a subagent only for large tasks that are genuinely independent and parallelizable, such as a wide multi-file investigation. Do not delegate work you can finish yourself in a handful of tool calls, and do not use subagents to verify or double-check your own work. If one subagent can complete the task, use one rather than several, and keep spawn counts low.
```

It applies when your harness supports subagents.